# Inference profile prefixes for Claude models on Amazon Bedrock

On the `bedrock-runtime` endpoint, a model is called by its inference profile ID: a routing prefix, a period and a base model ID. Five prefixes appear in Anthropic's model table (`global`, `us`, `eu`, `jp`, `au`), and Claude models fall into five groups by the prefixes they take.

**All five prefixes**
- Claude Opus 5.5: `anthropic.claude-opus-5-5`
- Claude Opus 4.8: `anthropic.claude-opus-4-8`
- Claude Opus 4.7: `anthropic.claude-opus-4-7`
- Claude Sonnet 5.5: `anthropic.claude-sonnet-5-5`
- Claude Sonnet 4.6: `anthropic.claude-sonnet-4-6`
- Claude Sonnet 4.5 (deprecated): `anthropic.claude-sonnet-4-5-20250929-v1:0`
- Claude Haiku 5.5: `anthropic.claude-haiku-5-5`
- Claude Haiku 4.5: `anthropic.claude-haiku-4-5-20251001-v1:0`

**Every prefix except `jp`**
- Claude Opus 5: `anthropic.claude-opus-5`
- Claude Opus 4.6: `anthropic.claude-opus-4-6-v1`
- Claude Sonnet 5: `anthropic.claude-sonnet-5`

**`global`, `us` and `eu`**
- Claude Fable 5.2: `anthropic.claude-fable-5-2`
- Claude Mythos 5.2 (limited availability): `anthropic.claude-mythos-5-2`
- Claude Opus 4.5 (deprecated): `anthropic.claude-opus-4-5-20251101-v1:0`

**`global` and `us`**
- Claude Opus 5.6: `anthropic.claude-opus-5-6`
- Claude Sonnet 5.6: `anthropic.claude-sonnet-5-6`
- Claude Fable 5.1: `anthropic.claude-fable-5-1`
- Claude Mythos 5.1 (limited availability): `anthropic.claude-mythos-5-1`
- Claude Fable 5: `anthropic.claude-fable-5`

**`us` alone**
- Claude Opus 4.1 (deprecated): `anthropic.claude-opus-4-1-20250805-v1:0`

A newer version does not always cover as many prefixes as the one before it. Claude Opus 5.5 and Claude Sonnet 5.5 take all five, while Claude Opus 5.6 and Claude Sonnet 5.6 take two.

These groups can change, since AWS adds prefixes over a model's life. AWS's Anthropic model cards may therefore show something different. Each card lists inference profile IDs together with the regions where they work, and it can also name regions where the base model ID is usable with no prefix.